**Is an amount of "50000" fifty thousand dollars? And does null mean unlimited?**

*"One member's spend summary shows amount \"50000\" in USD, and another shows null. So one has $50k and the other has no cap at all?"*

Both readings are off. In a `BetaSpendSummary` from the Claude API's beta organization API, `amount` is the effective limit written as a non-negative integer decimal string in the minor unit of `currency`. For USD the minor unit is cents, so `"50000"` is $500.

A `null` amount says only that no limit applies for that row's `period`. Periods resolve independently of each other, so a member with `null` on a daily row might still be capped by a weekly or monthly limit.